Picture a chatbot built on Claude that fields questions all day and must draw on one agreed body of information, whichever user is asking. What it needs is contextual consistency: the same context behind every reply. Knowledge base tools share that requirement. The way to meet it is to give Claude a fixed set of information and have it base its responses on that set. Among the prompting techniques for making Claude's output more consistent, the one that does this job is retrieval.